Oak National Academy's connector listing in the Claude marketplace says that Oak's content is written and quality-assured by subject experts, a point that it also makes under the heading "Made by teachers, for teachers". The listing draws a consequence for users of the connector: Claude "can work from a solid curriculum base rather than generating material from scratch."